A trainer at a health plan is preparing a walkthrough for new reviewers and needs to explain what the AI tool looks at first, second and last when a request arrives.

The Prior Authorization Review Skill from Anthropic's anthropics/healthcare GitHub repository gives Claude a fixed three-step order in `references/rubric.md`, under "How to Apply These Rules". First, Claude checks provider verification; an unverified provider means PENDING with a request for credentialing documents. Second, it checks code validation; any invalid CPT/HCPCS or ICD-10 code means PENDING with a request for corrected codes. Third, it evaluates medical necessity criteria: APPROVE if all required criteria are MET, PENDING with a request for more clinical documentation if any are NOT_MET or INSUFFICIENT, and PENDING if the case is unclear. These outcomes belong to Lenient Mode, the rubric's default policy.